For trade-show week, a lighting manufacturer wants its demo-script add-on opened to the booth staff, then reverted afterward. The developer currently leaves herself calendar reminders to change it by hand.

Installation settings in the Plugins API (Claude Enterprise organizations only) control who can use an organization-owned plugin. A setting applies to the whole organization or to one group, identified by the `{target}` part of the path:

```http
POST   /v1/organizations/plugins/{plugin_id}/installation_settings/{target}
DELETE /v1/organizations/plugins/{plugin_id}/installation_settings/{target}
```

A scheduled job can send the `POST` for the booth-staff group before the show and the `DELETE` on the same path when it ends, which removes that setting. Both accept an Enterprise Admin API key with `write:plugins`.

These calls concern one plugin. A default installation setting for all the plugins in a marketplace is set separately, with `POST /v1/organizations/plugin_marketplaces/{marketplace_id}`.